`CLAUDE_CODE_MESSAGING_SOCKET` holds the path of a Claude Code session's inbox socket, the place where other sessions on the machine deliver messages. Claude Code v2.1.224 or later sets it; the user doesn't, and settings `env` blocks can't. In sessions that bind an inbox socket, the path is exported to hooks and Bash commands at bind time, which comes before any hook runs if the session starts with messaging on. Each session exports its own socket, never one inherited from a parent. Arriving messages pass through the session's inbound controls.

```bash
echo $CLAUDE_CODE_MESSAGING_SOCKET
```